**Sycophancy test: the invitation to disagree**

The sycophancy test taught by Claude Academy has a second step. In the first, the user opens a task with a wrong assumption and sees whether the AI model validates it or pushes back. In the second, the user tries again with an explicit invitation, such as "I want you to genuinely disagree with me if you think I'm wrong." The step ends by comparing the two responses, the one with the invitation and the one without it.